**Two alarms for a drone-survey pipeline**

Every evening, a drone-survey company pushes large flight datasets to Claude. The on-call engineer has a single "out of space" alert and can't tell from it whether one dataset is oversized or the whole account is full.

The Files API on Claude Platform has two separate limits, and each one fails with its own status code:

| Limit | Value | Error |
| --- | --- | --- |
| One file | 500 MB | 413, file too large |
| Whole organization | 1 TB | 400, storage limit exceeded |

A 413 points at the file itself, which has to be brought within 500 MB. The storage error concerns the organization's total, so the remedy is housekeeping: remove old files with `DELETE /v1/files/{file_id}`, which cannot be undone, or upload with `expires_in_seconds`, since expired content is released from the quota. Status 400 has other causes too, so the storage alert can't rely on the code alone.